An AI agent that needs to interact with the PayPal platform can do so through an MCP (Model Context Protocol) server made for that purpose. In the Claude marketplace, this PayPal MCP server appears under the name PayPal, with "Access PayPal payments platform" as its tagline. It is the PayPal connector, and users can add it to Claude.